**Where to find a minimal Rivet setup for Zoom Team Chat**

A developer who wants the smallest starting point for a Zoom Team Chat app built on Rivet, with OAuth installation supported, can use an example that ships with a Claude plugin. Anthropic's knowledge-work-plugins repository on GitHub has a partner-built folder, and the Zoom plugin inside it contains a skill called rivet-sdk. Among that skill's examples is a short JavaScript bootstrap followed by the Marketplace settings it needs and a common API-call extension. Its title is "Getting Started Pattern (Single Module)".